Most partners of Dmitri's shipping API are backend systems that trade an ID and secret for a token with no person involved. He plans to reuse that flow for the remote MCP server he is submitting as a Claude connector.

Claude's connector authentication doesn't support it. The machine-to-machine `client_credentials` grant, where a token is issued with no user, isn't available. The consent-gated alternative is Anthropic-held client credentials, the `oauth_anthropic_creds` type.

Dmitri still creates a client ID and secret in his authorization server, and he enters them in the developer portal. The difference is that Anthropic uses them only for token exchange on behalf of consenting users, and each person goes through his standard OAuth consent screen when connecting. His server therefore needs a user sign-in flow. These credentials are tied to exact server URLs, so a listing with a URL pattern can't use them.